**`is_virtual` alongside a reply mode that a read returns**

`is_virtual` in the `updated_fields` of Claude Tag's `ccr_agent_updated` Activity Feed event means that no setting had been stored and no Bundle attached before your API request. Two values are ignored in that judgment. One is a reply mode that a person picked in Slack, even if a read returns it. The other is the starting model of a code channel, meaning a channel started from another channel. The Claude Tag API is in beta and available to Claude Enterprise organizations only.